**Q: IT pushed `forceLoginOrgUUID` to my machine and wants me on an API key for Claude Code. I'm currently signed in to Console without one. Can I just log in again on top of it?**

Log out first. Claude Code refuses the session when an Anthropic profile and an API key are both on the machine, and your keyless sign-in is stored as a profile. The logout command depends on how you signed in:

```bash
# keyless Claude Code sign-in
claude auth logout

# profile created by ant auth login
ant auth logout
```

Run the matching command in your shell, then log in to Claude Console again. With `forceLoginOrgUUID` deployed, that new login creates the API key, provided your Console role can create keys.